**Q: Admin here. Where do I stop Claude using members' location for web search?**

Go to your plan's settings: the Enterprise Plan settings if your organization is on Claude's Enterprise Plan, or the Team Plan settings if it's on the Team Plan. As an administrator, you can disable there the use of location data to enhance product features like web search.

Know the limit of that control before you describe it to your team. It covers only the optional, feature-related use of location. Anthropic also infers coarse-grained location (country or region level) from IP address and other signals for security and anti-abuse, and that inference is mandatory. It continues after you change the setting, because it cannot be toggled off.